`skills/rest-api/references/healthcare.md` is a reference file in the rest-api skill of the Zoom plugin, a partner-built Claude plugin kept in Anthropic's knowledge-work-plugins GitHub repository. Titled "Zoom Healthcare API", the file calls itself the "Authoritative endpoint inventory for Healthcare" and says that it mirrors the official Zoom API Hub OpenAPI document for that product area. Its full repository path is `partner-built/zoom-plugin/skills/rest-api/references/healthcare.md`.